An ethics board administrator skims a draft protocol's final pages to see which rules and ethical standards it cites. The investigator built it with the clinical-trial-protocol skill from Anthropic's anthropics/healthcare repository.

Step 4 of that skill gives Claude these regulatory references for category F of Section 11:

1. 21 CFR Part 50: Protection of Human Subjects
2. 21 CFR Part 56: Institutional Review Boards
3. 21 CFR Part 312 for drugs, or 21 CFR Part 812 for devices
4. ICH E6(R2): Guideline for Good Clinical Practice, November 2016
5. WMA Declaration of Helsinki: Ethical Principles for Medical Research, 2013

CFR stands for Code of Federal Regulations and ICH for International Council for Harmonisation. The third entry depends on the type of intervention. The category calls for 5-10 references in all, including additional FDA/EMA guidance relevant to the intervention or indication.